**`Edit(/docs/**)` in Claude Code project settings**

`Edit(/docs/**)`, placed in the project settings file `.claude/settings.json`, matches edits in `<primary working directory>/docs/`. Two readings of the leading slash are wrong. The rule doesn't refer to `/docs/` at the filesystem root, and it doesn't refer to `<primary working directory>/.claude/docs/`, even though the settings file sits in `.claude`.

```json
{
  "permissions": {
    "allow": [
      "Edit(/docs/**)"
    ]
  }
}
```